A recipe app gives Claude a `search_recipes` tool. During normal chat, the developer wants Claude to search when a question calls for it and simply reply when it doesn't. On the closing "summarize our chat" step, though, Claude should not search at all, and the developer has been relying on a sentence in the prompt asking it to refrain.

The Claude API's `tool_choice` parameter controls when Claude uses tools. Its default value lets Claude decide whether to call a tool, which suits the chat turns and needs no extra setting:

```json
"tool_choice": {"type": "auto"}
```

For the summary request, a different value means Claude cannot use tools:

```json
"tool_choice": {"type": "none"}
```

Both `auto` and `none` keep working on models such as Claude Opus 5.6 that reject the values forcing a tool call.